To tell Anthropic about a security flaw in its Rust SDK, a reporter can write to security@anthropic.com or fill in Anthropic's submission form on HackerOne. Either route is accepted. Both are listed under "Reporting a vulnerability" in the security policy of the Anthropic SDK for Rust, found in the GitHub repository anthropics/anthropic-sdk-rust.